# Worked Example: Adding a Checklist Item, a Query and an Image to a Notion Page

This example follows the Notion API reference in the notion-api skill of Anthropic's claude-tag-plugins repository. The goal is to add three blocks to the end of a page with `PATCH /blocks/{id}/children`, which accepts at most 100 blocks per request.

```json
{
  "children": [
    {"type": "to_do", "to_do": {"rich_text": [{"text": {"content": "Review the query"}}], "checked": false}},
    {"type": "code", "code": {"rich_text": [{"text": {"content": "SELECT 1"}}], "language": "sql"}},
    {"type": "image", "image": {"type": "external", "external": {"url": "https://example.com"}}}
  ]
}
```

Each appended element carries `type` together with a payload key of the same name.

The `to_do` block extends the payload `{rich_text, color, children?}` with `checked`. That base shape belongs to `paragraph`, `quote`, `toggle`, `bulleted_list_item` and `numbered_list_item`, and nested list items become sub-items. A `callout` extends the base with `icon` instead, given as `{emoji}` or `{external:{url}}`.

The `code` block's full payload is `{rich_text, language, caption}`. Besides `sql`, the language could be `bash`, `python`, `javascript`, `json`, `plain text` or one of roughly 60 others. A mathematical formula would go in an `equation` block, whose payload is a KaTeX `{expression}`.

The image has to be `external`, because that is the only form accepted when creating `image`, `video`, `audio`, `file` or `pdf` blocks. The other form, `{type:"file", file:{url, expiry_time}}`, is for Notion-hosted files, and those URLs expire after about 1 hour.

To tick the item later, send an update to `PATCH /blocks/{id}`. An update leaves `type` out:

```json
{"to_do": {"checked": true}}
```